**`content` in a tool result block (Claude API)**

The `content` property of a tool result block holds the output of the tool function, converted to a string. A tool result block is the structure a developer sends to Claude after running a tool that Claude requested. For a tool that reports the current time, `content` could be `"12:47:13"`, as in this Python example:

```python
{
    "type": "tool_result",
    "tool_use_id": response.content[1].id,
    "content": "12:47:13",
    "is_error": False
}
```